MCP Events (`io.modelcontextprotocol/events`) is an extension to the core Model Context Protocol specification, currently in Beta. It requires protocol revision `2026-07-28` or later, and both the client and the server have to opt in explicitly. Support is established through the standard MCP extension negotiation mechanism. The full specification lives in the modelcontextprotocol/ext-events repository, and SEP-3415 gives the design rationale.